**Q: In my React Native Zoom Video SDK app, I assumed I should join the session first and attach event listeners once I'm in. That's the usual order, right?**

The flow recommended by the video-sdk skill of the Zoom plugin, a partner-built Claude plugin in Anthropic's knowledge-work-plugins repository, puts them the other way around. SDK event listeners are registered with `addListener(EventType...)` after `initSdk` and before `joinSession(joinConfig)` is called:

```text
  -> initSdk
  -> addListener(EventType...)
  -> joinSession(joinConfig)
```

The listeners are therefore already registered when the app joins. The app then reacts to event callbacks to update its UI and session state.